# Briefing: where srt's Windows boundaries lie for users and processes

**Subject.** Anthropic Sandbox Runtime (srt) enforces filesystem and network restrictions on processes at the OS level. It is a beta research preview, and its Windows support is alpha. Two boundaries matter to anyone deploying it on Windows.

**The process boundary follows the session.** A sandboxed command does not outlive the session behind it. `srt-win exec` keeps watch on the process that launched it, and if that process crashes or is killed while the command runs, the command and everything it started are terminated at once. The exit code is 26, and `parseWindowsSandboxError` gives `session_ended`.

**The read boundary does not follow the user.** Each machine has one sandbox account and one sandbox group, shared by its users. The profile read grant, which opens listed directories of a user's profile to sandboxed commands, is made to that group. Once one person's profile is granted, someone at another account on the same computer who can use the sandbox can run a sandboxed command and read those directories. That includes per-user tools, the listed configuration files and anything added with `--include`. Write grants kept on project roots behave in the same way for reading: another user's sandboxed session can read a kept root but cannot write it.

**Recommended action on shared computers.** The srt README advises against applying the grant wherever more than one person has an account. At install time, pass `--skip-profile-grant` (`skipProfileGrant: true`). Where the grant already exists, run `srt-win profile forget`. The sandbox works without the grant.